**Q: Which event should I listen for to detect a model fallback in self-hosted Claude Managed Agents?**

There isn't one. A fallback happens with the `anthropic` inference provider when a safety classifier declines a request and another Claude model, chosen by Anthropic, answers in place of the agent's model. No event announces it.

You can see it by retrieving the session. When a fallback model produced the most recent reply, the retrieved session shows that model's ID where the agent's own model ID would normally be. Compare the ID on the session with the model configured on the agent, and a mismatch tells you the latest reply came from the fallback model.